`api/main.py` in the telecom example of Anthropic's anthropics/commerce-agents repository defines two demo profiles, the subscriber `demo-user` and the prospect `demo-user-2`. It also sets up in-process memory seeded from `data/memory-seed.json`, the add-to-cart button route (limited to devices and add-ons), and `GET /api/account` for the storefront chrome. Its companion, `api/merchant.py`, provides the overview's `today_snapshot` and the portal's `/base` read.